Unfamiliar values shouldn't crash a handler for the `workflow_run.status_ended` event, which closes a workflow run (one execution of the agent's program) in Claude Managed Agents (beta). If the outer type is new to you, record the run as ended in some other way. If the outer type is `error` and the inner one is new, record an error and log the `message`, which is safe. In `{"type": "error", "error": {"type": "timeout_error", "message": "..."}}`, the outer value is `result.type` and the inner value is `error.type`.